**Letting the API pick the block to cache each turn**

Marking the newest block by hand on every turn is optional in a Claude API message thread (beta), where the server holds the conversation briefly. The API can place the breakpoint on the final cacheable block of each request's `messages`, so history is read from the cache and the new turn is written to it. Two conditions come with this: repeat the same value on all requests, and count it as one of the 4 permitted breakpoints. The request-level argument in Python is:

```python
cache_control={"type": "ephemeral"},
```